AncestralFire is a plugin listed in the Claude marketplace for genealogy and family history work done with Claude. Its listing opens with the line "There's more to your family tree than names and dates." The plugin's stated aim is to help users get to know their ancestors, specifically their lives, the places connected to them, their stories, and primary historical records about them.